A **Configure** button shown with **Enterprise Frontier Safeguards** on the Claude Console's Programs page indicates that the organization has access to this Claude Platform beta. To get there, an Organization Admin clicks **Accept terms** on that card at platform.claude.com/settings/programs. The fallback, when the card offers no such button, is the Verification Portal (portal.anthropic.com), where **Accept terms** is clicked after signing in and selecting the organization.